**Questions and answers about message thread error codes (Claude Messages API, Python)**

These answers are for code that sends the beta `thread` field through `client.beta.messages.create` with `betas=["message-threads-2026-08-12"]` and doesn't use the SDK's thread helper. A message thread stores a conversation on the server for a short time. A *create* request starts one with the full conversation, and a *continue* request adds only new messages.

*Where does the API say which thread problem occurred?* The code is in the error body at `error.details.error_code`. Catch `anthropic.APIStatusError` and read the value cautiously, because `e.body` may not be a dict and any nested key may be absent:

```python
def error_code(e: anthropic.APIStatusError) -> object:
    body = e.body if isinstance(e.body, dict) else {}
    return ((body.get("error") or {}).get("details") or {}).get("error_code")
```

*Which codes call for a replay?* A continue request that fails with `thread_not_found`, `thread_already_continued` or `thread_continue_in_flight` is recovered by replaying. Send `system`, your saved history and the new messages in a fresh request with `thread={"type": "create"}`.

*Is `thread_not_found` always replayed?* There is one exception. If the previous reply was itself produced by a replay, the API can't store this conversation, so stop using `thread` for it.

*What does `thread_unsupported_request` require?* Give up on threading for that conversation. Send the failed turn and all later turns as ordinary requests holding the whole conversation and no `thread` field. The code can come back from a create request as well as a continue request, so both calls need a handler.

*What about any other error?* Re-raise it. On a continue request, only the four codes above are handled. On a create request, only `thread_unsupported_request` is handled.